**How to find out what personal information Anthropic has on your Claude account**

The place to go is Anthropic's Privacy Center. The Claude Help Center, Anthropic's support site for Claude, has an article on this question, but that article is a pointer and contains no set of instructions.

1. If you begin in the Claude Help Center, look for the article titled "How can I access the personal information that Anthropic has on my account?" It is filed in the "Team and Enterprise plans" collection, under "Security and compliance."
2. Read its answer, dated March 16, 2026. The whole of it is one sentence asking readers to refer to the Privacy Center for more information.
3. Go to the Privacy Center and look there for information on accessing the personal information tied to your account.

You can skip the first two steps, because the Help Center article lists no steps, settings or request form of its own. Someone who already knows that the Privacy Center is the destination loses nothing by starting there. When a colleague asks how to see the personal information Anthropic holds on their Claude account, send them to the Privacy Center directly.